`user.tool_confirmation` is the event that Anthropic's `ant` CLI sends when someone answers an approval prompt in `ant beta:sessions connect`. The prompt appears when a tool call in a Claude Managed Agents session is waiting for approval, either under `always_ask` or under `auto` with no determination. The input line then reads **Allow tool call?** and offers **Yes**, **No** and **No, and tell the agent why**. A reason typed for the third choice is included as `deny_message`.